Recruiters using a résumé-screening tool wait while Claude writes several paragraphs per candidate and narrates every lookup. They only read the verdict and three reasons. Timing shows that most of the wait is long visible output.

On the Claude API, the first step is to cut output tokens. The developer specifies an output shape, such as a verdict plus three short reasons, or uses structured outputs. In the agent portion, the developer asks for no commentary between tool calls.

Faster output comes second. Fast mode provides it and costs more, and the other route is changing the model.

Shortening has risks that the project's eval must check. An output shape can cut content the task needs, such as a caveat about a gap in a candidate's history. In an agent, shorter replies also change what happens next.